Halfway through cleaning up a deck assembled from a partner agency's slides, event planner Sofia notices that Claude has stopped to ask for her approval. She is short on time and tempted to approve whatever appears.

That pause is a safeguard in Claude for PowerPoint, Claude's add-in for PowerPoint. Whenever Claude proposes a risky operation, the user is asked to confirm before the operation runs. The confirmation deserves a careful read, and more so when the file came from an external source, as Sofia's did. Outside files can contain prompt injections, meaning hidden instructions that try to steer Claude into extracting data, modifying records, or doing something destructive. Sofia should read what Claude proposes, compare it with what she actually asked for, and confirm only if the two match.